A contractor, Mei, is writing a configuration check for a publisher's editing agent. She compares its permission to start helper threads with `true`, and the check does not fit the data she is reading.

The cause is the schema of the `anthropic_beta_agent` data source in the Anthropic Terraform provider, which is in public beta. Under `multiagent.multiagent_20261001`, none of `advisor`, `subagents` or `workflows` is a boolean. Each is expressed through two nested attribute blocks, `disabled` and `enabled`. The `disabled` blocks have no attributes at all. The details sit under `enabled`: `model` for the advisor, and `inline_agents` and `predefined_agents` for subagents and for workflows.

Mei outputs the attribute so she can write her check against those blocks:

```hcl
data "anthropic_beta_agent" "editor" {
  agent_id = var.agent_id
}

output "subagents" {
  value = data.anthropic_beta_agent.editor.multiagent.multiagent_20261001.subagents
}
```